**Does a new tunnel release under Argo CD need your own registry?**

Only older Argo CD versions need one. When a Claude Enterprise MCP tunnel moves to a new release on a version before 3.1, the verified chart goes into a registry under your control whose tags are immutable, and the Application names its exact version. From 3.1 onward the step is different: the digest of the chart is entered in `targetRevision`. Wait for the upgrade procedure's checks to pass before you set the chart by either route.